A bootcamp instructor gets a question from a student: if AI keeps improving at writing software, is it worth learning to check other people's changes at all?

cubic, a code review platform that uses Claude, set out its view in Anthropic's case study on the company. cubic expects the traditional boundaries between writing and reviewing code to blur as AI changes development workflows. The case study also notes that AI is enabling more people to write code, including non-developers, which increases the need for effective review tools.

On the student's main point, cubic believes code review will remain essential even as AI becomes more sophisticated. Its reason is that software development requires collaboration and shared understanding across teams. The instructor can present this as one company's expectation about the future and not as a measured result.